Anthropic's On-Call Kit states that Claude is never the detector. A team's existing alerting stays primary: alerts fire into channels, and page-worthy ones page humans directly. Claude watches the alert channels, triages what fires and correlates across them, because five alerts are often one incident. For a new service with no alerts yet, Claude drafts conservative starter rules for a human to install before launch.